A procedures analyst at an insurer has just rewritten the steps for handling refund requests. An AI agent also handles those requests, and she wonders whether its instructions can wait until next quarter.

They should not wait, according to Anthropic's forward deployed engineering (FDE) agent playbook. When a procedure changes, the agent's instructions should be updated at the same time, so the agent is not working from old and new guidance side by side. Keeping the agent and the SOP (standard operating procedure) in step is one of the responsibilities of a live agent's owners.

The flow also runs in reverse. Each decision that subject matter experts (SMEs) make during the build goes back into the SOP. The enterprise ends up with sharper procedures for its people as well as for its agent.